### Async tools in the Anthropic PHP SDK

Async tools arrived in version 1.19.0 of the Anthropic PHP SDK (anthropic-sdk-php), released on 2026-12-09. The feature brought three additions: a `status` field on tool results, a tool named `wait_20261101`, and `capabilities.async_tools`. Claude Managed Agents changed in the same version. Its sessions and deployments gained `async_tools`, and its custom tools gained `permission_policy`. The release grouped these together as async tools and Managed Agents custom tool policies.